**From what I heard, the review part of Anthropic's Claude Code Level 1 workshop is just running one review command. Is that all there is?**

Running a command is only one of three checks. In the "put checks in place" step of "Claude Code, Level 1: From Ticket to Pull Request", attendees run `/code-review`. They also build a subagent that reviews against their standards, and they add a hook that blocks a bad push. The step corresponds to the workshop's habit of letting subagents and hooks check the work. Anthropic lists the review subagent and the push-blocking hook among the things attendees leave with.